**Q: What two calls would let me warn people before their Claude Enterprise cap blocks them? We use Python.**

Start with month-to-date spend per member from the Usage and Cost Analytics API, then fetch caps from the Spend Limits API for the top spenders, sending their IDs in batches:

```python
client = anthropic.Anthropic()

cost_rows = client.beta.organization.analytics.cost.list(
    starting_at="2026-06-01T00:00:00Z",
    actor_types=["user_actor"],
    group_by=["actor"],
    limit=1000,
)

effective_limits = client.beta.organization.spend_limits.effective.list(
    user_ids=["user_01AbCdEfGh", "user_01JkLmNoPq"], limit=100
)
```

Take the IDs from each cost row's `group.actor.user_id`, choosing either the highest spenders or everyone above a dollar threshold. Every effective-limit row returns the cap as `amount` alongside `period_to_date_spend`, and your code compares the two. The Enterprise Admin API key needs `read:analytics` and `read:spend_limits`, and both lists are paginated, so go through every page.